Working well with AI while building a product involves deciding what to hand over, instructing the AI precisely, evaluating what it produces and owning what ships. AI Fluency for Builders, a course on Claude Academy, names these four connected competencies Delegation, Description, Discernment and Diligence, and it practices them on real tasks between framing a customer problem and shipping a product. Together they form the 4D Framework.